**What exactly gets shut down when I pause a flagged agent?**

*Weighing whether to pause during a risk detection fix on self-hosted Claude Managed Agents. I need the blast radius.*

A pause halts the agent while you repair it, and it has three effects. Every running session of that agent stops. No new sessions can start. The sandboxes of all the agent's sessions end, which covers every session and not just the flagged one. That third effect outlasts the pause: when you resume the agent, new sessions are allowed again, but the sandboxes that ended do not come back.